**Claude Code as a way to build with the Claude API**

Claude Code can be used to build with the Claude API. Using it doesn't remove the developer's need for judgment: reviewing the code that the agent writes requires knowing what good code looks like. Claude Platform 101 covers this in a standalone lesson, "Building with Claude Code", which uses the TypeScript SDK (`@anthropic-ai/sdk`) with Node and npm.